**Q: I assumed caching works per message, so I'd need two separate messages to cache a reference text but not the question about it. True?**

No, one user message is enough. In the Claude API, `content` can be a list of text blocks, and the `cache_control` marker goes on an individual block. Put the fixed reference text in the first block with the marker, and the question in a second block:

```json
"messages": [{"role": "user", "content": [
  {"type": "text", "text": "<shared context>", "cache_control": {"type": "ephemeral"}},
  {"type": "text", "text": "<varying question>"}
]}]
```

The question block gets no marker because it differs on every request. Marking the end of the prompt instead would write a new cache entry each time, and none would be read.